**In our Idira SWA IDs, the container name comes before the service account segment. If I cut the prefix off there with `*`, isn't my Claude federation rule far too broad?**

On its own, it would be. A `subject_prefix` ending in `*` grants access to every workload whose SPIFFE ID (the identity that Idira Secure Workload Access assigns) starts with that prefix, whatever follows. The fix uses two parts of the Workload Identity Federation rule together. Put the `*` in `subject_prefix` at the point where the pod or container name appears. Then add a `condition` that checks the rest of the ID, such as your service account segment, so the rule narrows back down to the workload you intend.